**Checking whether a prompt works**

Four checks give a fast read on a prompt: fit between the output and the specific requirements, the number of attempts needed to get the result, format consistency over repeated attempts, and avoidance of common mistakes such as failing to iterate. Going further means measuring effectiveness objectively, a topic taught in Anthropic's prompt engineering course at anthropic.skilljar.com. Both the checks and the pointer to the course come from "Best practices for prompt engineering for 2026," Anthropic's guide of November 10, 2025.